What keeps a lengthy agent run from flooding its context window? One answer on Claude Platform is to stop front-loading: the agent saves its findings to files as it goes and pulls them back on demand, leaving only material for the task at hand in active context. The approach is called just-in-time context retrieval. The feature that provides it for Claude 4 and later models is the memory tool, whose files persist across conversations.